Lucas teaches evening accounting classes in Toronto and is curious about the kinds of tools people make with Claude. He has no account and doesn't want to sign up just to look around. His co-instructor, Siobhán, works remotely from Dublin and would like to browse along with him.

Lucas can use Claude's public Explore page, which the Claude changelog described on December 9, 2026. Alongside the Explore page where Team and Enterprise users find artifacts their coworkers share, there is a public Explore page, and anyone can browse it without logging in.

Siobhán's situation is different because of a regional limit. The public Explore page isn't available in the EU or UK, and Ireland is in the EU, so she can't browse it from Dublin. A colleague in London would face the same restriction.